`identity_token_provider` is the argument of `WorkloadIdentityCredentials` that supplies the workload's JWT for Workload Identity Federation in the Anthropic Python SDK. Give it an `IdentityTokenFile` with the token's path, then pass the credentials object as `Anthropic(credentials=...)`. All three names are imported from `anthropic`. The last line below prints the first text block of the Claude API reply.

```python
from anthropic import Anthropic, WorkloadIdentityCredentials, IdentityTokenFile

client = Anthropic(
    credentials=WorkloadIdentityCredentials(
        identity_token_provider=IdentityTokenFile(
            "/var/run/secrets/anthropic.com/token"
        ),
        federation_rule_id="fdrl_...",
        organization_id="00000000-0000-0000-0000-000000000000",
        service_account_id="svac_...",
        workspace_id="wrkspc_...",
    ),
)

message = client.messages.create(
    model="claude-opus-5-6",
    max_tokens=1024,
    messages=[{"role": "user", "content": "Hello, Claude"}],
)
print(next(block.text for block in message.content if block.type == "text"))
```